`result.custom_id` and `result.result` are the two parts of each item that the TypeScript SDK yields from Claude's Message Batches API. The former repeats the identifier assigned to the request at batch creation. The latter describes the outcome, and its `type` takes one of four values: `"succeeded"`, `"errored"`, `"canceled"` or `"expired"`. In the loop below, `client` is an `Anthropic` client and `messageBatch` is the batch returned by `client.messages.batches.create()`.

```typescript
for await (const result of await client.messages.batches.results(messageBatch.id)) {
  console.log(`[${result.custom_id}] ${result.result.type}`);
}
```